The appKey prefix is a part of the signature that Zoom Meeting SDK Web v5.0.0 and later requires, according to the troubleshooting guide in the Zoom plugin from Anthropic's knowledge-work-plugins repository. The guide marks the bare pre-5.0 format as wrong for these versions, and it also states that the signature must use the HS256 algorithm. Missing either requirement is a listed cause of Error 3712, "Signature is invalid".

```javascript
// WRONG (pre-5.0 format)
signature: "eyJhbGc..."

// CORRECT (5.0+ format)
signature: "appKey:sdkKey.eyJhbGc..."

// MUST use HS256
jwt.sign(payload, secret, { algorithm: 'HS256' });
```